Some questions in an MCP server evaluation may be impossible to solve with the tools the server currently offers, and that is acceptable. A question may also depend on a specific output format, for instance JSON vs. Markdown or datetime vs. epoch time. The underlying principle is that the server should not limit which kinds of questions get written, so authors stay free to make them challenging and complex. It is one of the question guidelines in the MCP Server Evaluation Guide of the mcp-builder skill in Anthropic's anthropics/skills repository.